**A halted job that timed out anyway**

An analyst using a market research dashboard interrupts a large competitor survey, planning to pick it up later. On returning, she finds it finished with a timeout, although it had been paused.

The dashboard is built on Claude Managed Agents (in beta), and the survey is a workflow run: the background execution of a program that the agent wrote to coordinate many agents. Pausing doesn't freeze a run's clock. Its lifetime keeps passing, so a paused run can end with `timeout_error`. The passing of its lifetime is also the only way a paused run ends by itself.

The developer should keep listening after a `user.interrupt`, because a run that ends after the interrupt still sends `workflow_run.status_ended`. The dashboard can read that event's `result` to show the outcome. To have the survey continue, the app sends a `user.message` asking the agent to continue its runs.